The `compaction` block is a content block that the Claude API returns when compaction, the beta feature that summarizes earlier context server-side, is in use. The application must send this block back on later requests. In the Python SDK the way to keep it is to store the whole `response.content` list as the assistant turn, since saving only the text would drop it.

```python
messages.append({"role": "assistant", "content": response.content})
```